**Why do the web pages Claude builds for me all look so plain? Is it just bad at design?**

It isn't a lack of design knowledge. The Claude Cookbook guide "Prompting for frontend aesthetics," published October 21, 2025, says Claude can generate high-quality frontends and has strong knowledge of design principles, typography and color theory. The plainness comes from its defaults: without guidance it tends toward generic, conservative designs, and it picks safe choices unless you explicitly encourage it to do otherwise. The guide's example code runs `claude-sonnet-5-5`. If your request only describes what the page should contain, expect a cautious look. Add explicit design direction to your prompt to get more distinctive, polished output.